# Configuration review: a lockdown proposal for Code sessions

A colleague proposes these Claude Desktop on 3P keys for Code sessions and writes, "Nothing can reach other hosts or folders."

| Key | Proposed value |
| - | - |
| `allowedEgressHosts` | Two internal hosts |
| `allowedWorkspaceFolders` | One project root |
| `isLocalDevMcpEnabled` | `false` |
| `allowedPluginMcpServers` | One entry |
| `deniedPluginMcpServers` | One entry |

**The claim is too strong.** `allowedEgressHosts` produces a network sandbox restricted to the two hosts, `allowManagedDomainsOnly`, and `WebFetch` allow rules for those hosts. The allow rules don't block other hosts, and entries that are objects can apply differently. `allowedWorkspaceFolders` produces a filesystem sandbox for shell commands. Some devices run neither sandbox, and hooks, local MCP servers, mods and other processes stay outside them on devices that do.

**One mapping won't trigger.** `isLocalDevMcpEnabled` set to `false` produces its `allowedMcpServers` list, which admits remote servers and some of your plugins' local servers with `allowManagedMcpServersOnly`, only when `allowedPluginMcpServers` is unset. Here it is set, so the session gets `strictPluginOnlyCustomization` set to `["mcp"]`, an `allowedMcpServers` list holding the one entry, and `allowManagedMcpServersOnly`. Neither mapping needs `managedMcpServers`.

**The deny list stands alone.** `deniedPluginMcpServers` becomes a `deniedMcpServers` list, and it would still do so if the allow list were dropped.

**Precedence is unaddressed.** All five keys arrive as managed policy, which beats user and project settings but can be replaced by a separately deployed Claude Code policy. One piece survives replacement: the workspace root is also passed as `additionalDirectories` at launch, which always applies.